**Forcing a tool call when async tools are declared**

If you require a tool call in a request that uses async tools on the Claude Messages API, the call you get back may be a wait for a pending result. The wait tool is declared in `tools` and is treated as one of the request's tools, so forcing can land on it. This holds only where forced tool use is permitted by the model and thinking setting. With a `tool_choice` of `tool` you can name the wait tool on purpose, while `any` leaves it among the possible picks.